Felix owns a kitchenware shop and already knows his stars. What puzzles him is everything else: the pans that sell moderately, the gadgets gathering dust, and what to prepare for next month.

Four parts of the 30-day brief from the content-strategy skill, in Anthropic's Small Business plugin, answer him. Middle performers go under "Hold steady", where the aim is to maintain visibility with no heavy lift. Slow movers go under "Reposition or pause", with discounting, bundling or pausing as the options to consider. "Seasonal opportunities" covers what is coming next month that he should position for now. "Recommended offers" proposes a bundle, discount or free-trial strategy based on his sales data. So the moderate pans stay visible without much work, while the dusty gadgets become candidates for a markdown, a bundle or a pause.